Some developers learn best by following lessons in order, one step after another. For learning to build with Claude in that way, the address to visit is https://academy.claude.com/courses. The step-by-step lessons located there are Anthropic's Courses, one of the learning resources that accompany Claude Platform and the Claude API.